**The eight launch review categories in product-legal**

The Eight-Category Launch Review Framework, used by the launch-review skill in Anthropic's product-legal plugin (Product Counsel, in anthropics/claude-for-legal), lists its categories in this order:

1. Contractual commitments
2. Privacy
3. Security
4. IP
5. Third-party interactions
6. Regulatory / sector-specific
7. Marketing claims
8. AI governance

IP here means intellectual property. A team without its own review framework gets these eight by default.